"How Anthropic's business development team uses Claude to run inbound and outbound at scale" is an article by John Albert, a business development rep (BDR) at Anthropic. It was published on claude.com on August 7, 2026, filed under the product Claude Cowork. Albert describes three uses his team makes of Claude: researching account books, drafting replies to customers, and handling the ad-hoc requests that used to queue behind data teams.